**Stop the runs or wait them out**

Before changing a Claude Managed Agents (beta) session's `agent`, archiving it or deleting it, its dynamic workflow runs need to be closed. If the work is no longer wanted, ask the agent to stop its runs. If it is, wait for all of them to finish, bearing in mind that a paused one might never do so unaided. Interrupting is no shortcut: it ends no run and leaves the `workflow_run_open` error from `sessions.update()` in place. For archive and delete, also wait for an `idle` session. The event that marks each run closed is `workflow_run.status_ended`.